The storefront-mcp-server README in `anthropics/commerce-agents` says to put the server behind HTTPS, with a credential registered in a Managed Agents vault, which is where the hosted agent's credential for its MCP calls comes from. Two arrangements are offered. The first uses one vault credential per customer session. The second uses a service credential plus a signed customer claim, and your gateway verifies that claim on each request.